After a better ticket routing system goes live, for example one that uses Claude, support agents should be resolving more tickets and each resolution should cost less over time. A gain of 10–20 percent in tickets resolved per agent per day or hour is the target for agent productivity. Many organizations also seek to lower the average expense of resolving a ticket by 10–15 percent, the metric known as cost per ticket.